# Worked example: writing a Linked billing token into an agent's sandbox in Python

An agent runs in a sandbox on behalf of one customer linked through Claude Platform Linked billing, a feature of the Claude Platform OAuth beta. The agent calls Claude with that customer's OAuth access token. Your back end refreshes the token, so each new one has to reach the sandbox.

You build the delivery channel yourself. The back end sends the new token over it to code inside the sandbox, which runs as the agent's user and calls this Python function:

```python
import json
import os
import tempfile
from pathlib import Path


def write_credentials_file(
    config_dir: Path, profile: str, token: str, expires_at: int
) -> None:
    """Run this in the sandbox, as the agent's user."""
    credentials_dir = config_dir / "credentials"
    credentials_dir.mkdir(mode=0o700, parents=True, exist_ok=True)
    body = {"type": "oauth_token", "access_token": token, "expires_at": expires_at}
    handle, temporary_path = tempfile.mkstemp(dir=credentials_dir)  # mode 0600
    with os.fdopen(handle, "w") as temporary_file:
        json.dump(body, temporary_file)
    os.replace(temporary_path, credentials_dir / f"{profile}.json")
```

The `mkdir` call creates a directory named `credentials` under the config directory, with mode `0700`. The body has three fields: `type` set to `oauth_token`, the `access_token`, and `expires_at`. Next, `tempfile.mkstemp` opens a fresh file with mode `0600` in that directory, and `json.dump` fills it. Finally `os.replace` renames the finished file over `<profile>.json`. Because the content is complete before the rename, the agent never reads a partly written file.

The function does not check the token's remaining life, so the caller must. Write only a token with more than 30 seconds to go before `expires_at`.

The Anthropic SDK picks up the replacement by rereading the file. It does so during the final 2 minutes before `expires_at`, and the Java SDK does so during the final 30 seconds.